Two conditions govern data handling when Claude browses through an application-run browser: eligibility for zero data retention, limited by the restrictions on Covered Models, and no coverage under HIPAA readiness. Requests are not blocked because of the second condition. Which calls do these terms reach? They belong to the browser use tool on Claude Platform, so they apply to Messages API requests that carry that tool. Stated as an endpoint, the scope is `/v1/messages` with the `browser` toolset.